**This bucket passed Test setup once. Now the verify role check fails. Where do I start?**

Start with what was deployed. For Enterprise Frontier Safeguards (EFS, in beta) storage on Amazon S3, this applies when the bucket passed before or its roles don't have fixed names like `anthropic-efs-ingest`.

Confirm that the AWS setup completed with the file or values from the **Connect storage** dialog. Confirm too that the AWS account ID and region that you entered are the ones you deployed in. Changing either requires deleting the storage destination and connecting a new one.

A setup file copied from anywhere else can create roles under names that the test can't find. If you used one, delete the storage destination, connect a new one with a new bucket name, and use the dialog's file.